**The API field that corresponds to Your spend in the Console**

**Your spend** on the Claude Console's User profiles page is your own cost for a profile's requests, and requests paid by a linked customer add nothing to it. The matching measure in the Usage and Cost Analytics API is `amount` on the cost endpoint: the cost when the request is yours to pay, and 0 when a customer covers it through Linked billing (Claude Platform OAuth, in beta). The list price for either kind of request appears in `list_amount`.